When a single-cell dataset spans several batches, batch can be included in the RNA velocity model itself. The scvi-tools skill in Anthropic's bio-research plugin shows how in its reference on veloVI, a deep learning velocity method, under the heading of batch-aware velocity. The change is made at the setup stage, before `scvi.model.VELOVI(adata)` is constructed and `model.train()` is called: `setup_anndata` receives one extra argument, `batch_key="batch"`.

```python
scvi.model.VELOVI.setup_anndata(adata, spliced_layer="spliced", unspliced_layer="unspliced", batch_key="batch")
model = scvi.model.VELOVI(adata)
model.train()
```